**Asking "did you attach it?" proves nothing**

A property management portal needs a PDF report for every building owner. As a safeguard, its developer sends a follow-up message asking Claude whether the file was delivered.

That question asks about data Claude never gets. With the code execution tool, files at the top level of `$OUTPUT_DIR` (a fresh directory for each Bash command) are captured into the result's `content` list as `file_id` entries. The application receives that list, but Claude does not, even though the tool description tells Claude to share files by copying them there.

Prompt Claude to copy the file and list the directory within one command instead:

```bash
python /tmp/make_report.py && cp /tmp/report.pdf "$OUTPUT_DIR/" && ls "$OUTPUT_DIR"
```

Seeing `report.pdf` in the `ls` output confirms the capture. A separate later command would list a different, empty directory.